A plugin created by your API key at or after the time of your first create attempt is one you can continue with after a failed upload to Claude Platform's Plugins API. Compare its `created_at` with that time, remembering that the server's clock and yours can differ. You locate the plugin through `details.plugin_id` in the response to the resent Create a plugin request, when that response is `409 plugin_name_taken`. If the ID is absent, the plugin is not yours, or it is older, use the error guidance for `plugin_name_taken`.